**Viewing, fetching and exporting brand content in Claude**

Exporting creative from within Claude maps to the listed tool `frontify_export_creative`, with `frontify_cancel_creative_exports` named for canceling such exports. Showing content is covered by `frontify_display_assets` and `frontify_display_templates`. The same set also holds `frontify_get_assets_data`, `frontify_get_brand` and `frontify_generate_url`. Together these seven tools for displaying, retrieving and exporting content come from the tool list of a plugin in the Claude marketplace on claude.com named Frontify.